**Design note: where to validate tool input when streaming with the Claude Java SDK**

Tool input is the JSON argument object attached to a tool call. When a Claude API response is streamed, that input can be incomplete or malformed, and a Java application needs a check somewhere. The right place depends on who executes the tool.

**The application runs tools itself.** In this design the code streams a response, lets `MessageAccumulator` build the final message from the events, and then dispatches the tool calls it finds. The accumulated message reports truncated input and invalid JSON the same way, as `{}`. Before dispatching, the application should read `stopReason()` on the message and examine the input. A search tool that needs a query, for example, should not be invoked with an empty object.

**The tool runner runs them.** The SDK's tool runner executes tools for the application, and it can stream as well. A call to `toolRunner.streaming()` delivers one `StreamResponse` per turn while the runner goes on running tools. It treats the two failure cases differently:

- A call cut short by `max_tokens` is skipped.
- A call with invalid JSON as input is run anyway.

The second case moves the check into the tool's own code. The same search tool, when driven by the runner, should confirm that its query is present before doing any work.